Sam runs a group of Claude Code agents in side-by-side terminal panes, with one agent coordinating the rest. He clears the coordinator's conversation to start fresh, and a plan that had already been approved no longer counts as approved. On another day, a pane left running after the coordinator ended has everything it asks for turned down.

The panes are split-pane agent teammates, and the coordinator is their team lead. Claude Code 2.1.323 (November 12, 2026) changed these teammates to check that requests come from their team lead. Two consequences were reported:

- A teammate that outlives its lead has its asks refused.
- Plan approvals must be re-sent after `/clear` or `/resume`.

Sam now has plan approvals sent again whenever he uses `/clear` or `/resume`, and he keeps the lead running for as long as its teammates still have work to do.